Failure without an error event is what a memory store mount problem looks like from the client side of a self-hosted Claude Managed Agents (beta) environment. The sequence is short. The SDK `EnvironmentWorker` (Python, TypeScript, Go) claims a work item, finds that an attached store can't be mounted, logs the reason and fails the work item. No error event follows on the session. What the client can observe is a session sitting `idle` with the stop reason `requires_action`.